A budget analyst at a state agency keeps a text file of prompts and pastes them into Claude one by one each morning. A colleague in another bureau says her Claude already knows their review routine and responds to short typed commands, and she got all of it with one install. The analyst wonders what she added.

She most likely installed a plugin. In Claude Desktop for Claude for Government, a plugin is a package that adds capabilities to Claude in a single step. A plugin can carry skills, slash commands, sub-agents, and hooks, so several additions arrive together instead of being set up separately. To see what his own organization offers, the analyst goes to **Plugins** in the Claude Desktop sidebar, opens a plugin from the list his administrators have made available, and clicks **Add**.